`prefix_mismatch_behavior` is the Claude API setting to know when turns are reinserted after compaction at a token threshold, the beta feature that summarizes older turns once input tokens reach a set trigger. On models with preserved thinking, reinserted turns do not keep their thinking. Setting this value has the API drop it:

```
prefix_mismatch_behavior: "drop_block"
```

The alternative is for the developer to strip the thinking from those turns before reinserting them.